Some GoHighLevel requests have nothing to do with invoices or payments, and none of the other installed skills may match them. For those cases, MakeBox's Invoices & Payments for GoHighLevel plugin for Claude has a fallback that can read or change the rest of GoHighLevel and display the full range of what MakeBox offers there. That fallback skill is `more-gohighlevel-tools`.